A consultant is preparing a workshop for a hedge fund's middle-office staff and needs a short list of daily jobs where AI agents could realistically be put to work.

Anthropic's guide "The AI Investment Firm" names four main use cases for middle-office operations:

1. Reconciling positions and investigating breaks, which are the mismatches that reconciliation turns up.
2. Handing shared-inbox triage to an agent that watches the team's shared mailboxes.
3. Checking reports, notices and confirms against the firm's records.
4. Briefing the team before market open with a one-page brief drafted by Claude.

The guide's reasoning for applying agents here is that operations work is high-volume and rule-bound, and teams already measure it. If workshop attendees ask which of the four comes first, the guide calls reconciliation the usual place to start.